The Runway Dev plugin, listed in the Claude marketplace, has five tools for Model Routers, whose configurations a coding agent can manage through the plugin's connection to a Runway Dev account. They are:

- `create_model_router`
- `get_model_router`
- `list_model_routers`
- `update_model_router`
- `delete_model_router`

A Runway Dev account is needed to access project resources, and media generation itself runs through the Runway API in the developer's application.